**Worked example: studying a real estate sector with Claude, one batch at a time**

An analyst wants to understand real estate investment trusts (REITs) using Claude's financial analysis capabilities. The first draft of her prompt reads:

```
Analyze all REITs
```

That wording names no companies and places no limit on how many Claude should cover. She narrows it to a single subsector and lists the tickers:

```
Analyze these 5 industrial REITs first: PLD, DRE, FR, TRNO, STAG
```

Two further additions improve the request. She opens with her end goal, because Claude can suggest appropriate approaches when it knows upfront what the work is for. She also says how she wants the answer laid out, choosing among a table, bullet points and a narrative. The prompt she sends is:

```
My end goal is to compare REITs and shortlist investment candidates.
Analyze these 5 industrial REITs first: PLD, DRE, FR, TRNO, STAG.
Present the results as a table.
```

When the response arrives, she reviews these initial results before asking for anything more. Only then does she proceed to an additional group of REITs.

Working this way gives her two things. A small batch receives thorough analysis from Claude. The pause between batches also lets her refine her criteria in light of what the first five companies showed, so that the second group is examined against the improved criteria and not against her first guess.